**Q: How do we keep one team from using up our whole Claude for Government balance without anyone noticing?**

Administrators have three tools for this in Claude for Government, Anthropic's usage-billed platform for federal and state agencies. First, they define user tiers, which carry spend limits and model limits per group, so each group is bounded in how much it spends and which models it uses. Second, they can track usage both by user and by model, which shows where the spending is going. Third, they get burndown alerts, notifications that arrive before a balance runs low. The tiers set limits in advance, the tracking shows consumption, and the alerts warn administrators while some balance remains.